On a QA team, Mei maintains a Claude Code slash command that wipes the test data. She wants to know exactly what changes if she locks it so that a person has to start it.

The lock is `disable-model-invocation: true`, placed in the command's YAML frontmatter (the metadata between `---` lines at the top of the file):

```yaml
---
description: Delete all test data
disable-model-invocation: true
---
```

Once the field is true, the command can be invoked only by a user typing `/command`, meaning the slash followed by the command's name. It is no longer available to the SlashCommand tool, which is the route for programmatic invocation by Claude. The frontmatter reference in the plugin-dev plugin, part of the anthropics/claude-plugins-official repository, describes this setting as "Safer for sensitive operations". The field's default is false, so Mei's command stays programmatically invokable until she adds the line.